**Minimum tool version for letting Claude call my tools from code?**

`code_execution_20260120`. Programmatic tool calling, the Claude API feature in which Claude's code invokes your tools inside a code execution container, needs the code execution tool at that version or a later one. The entry in a Python request's `tools` list looks like this:

```python
{"type": "code_execution_20260120", "name": "code_execution"}
```

The version is necessary but does not guarantee support, since the model matters too. Claude Haiku 4.5 accepts `code_execution_20260120` and later versions yet does not support programmatic tool calling.